A craft brewery's batch-planning agent accumulates two kinds of clutter over a long session: old fermentation-tank readings returned by tools, and Claude's reasoning from earlier turns. Its developer wants both removed, and wonders whether the cleanup happens as each request is handled or whether one kind waits until later.

Context editing on the Claude API handles both, in beta, behind the header `context-management-2025-06-27`. Tool use clearing (`clear_tool_uses_20250919`) removes old tool results. Thinking clearing (`clear_thinking_20251015`) manages thinking blocks from earlier turns. Each strategy can be configured independently through `context_management` on `/v1/messages`.

The timing is the same for the two: both kinds of edit are applied in real time, before the prompt reaches Claude. This real-time handling is the detail stated under the feature's zero data retention eligibility, which carries restrictions for Covered Models. Context editing is not HIPAA eligible.